**Compliance settings that block reading a remote session**

Either the organization that a remote session belongs to or the organization of the API key making the request can have compliance settings that forbid reading its remote sessions through the Compliance API. A request for such a transcript to Retrieve remote session messages then fails with status 403, and repeating it keeps failing until the settings are changed. Clients can recognize the case by checking `error.details` for the `error_code` value `organization_compliance_restricted`.